Claude Fable 5.1 is the model that Anthropic describes as "next generation intelligence for long-running agents." Anthropic lists it as suited to multi-day autonomous projects and to expert-level work for frontier research. On the Claude Platform, input costs $10 / MTok (per million tokens) and output costs $50 / MTok. Prompt caching for Fable 5.1 is priced at $0.25 / MTok for reads and $12.50 / MTok for writes, and these cache prices reflect a 5-minute TTL (time to live).